`file_id` sources, which reference a PDF previously uploaded with the Files API, have a special requirement on Microsoft Foundry: they need a Hosted on Anthropic deployment. That is the single condition attached to Claude's PDF support on the platform, which is otherwise available for all Claude models through the Messages API. In Python, with `file_upload` holding the result of the upload, the affected block has this shape:

```python
{
    "type": "document",
    "source": {"type": "file", "file_id": file_upload.id},
}
```